**Scheduling work that can't depend on your machine**

Some Claude Code automation has to happen overnight with the laptop powered down, and some should begin in response to a GitHub event or an API call. A local scheduled task in the Desktop app is the wrong fit for both, since it depends on the app running on an awake computer. The feature to create in these cases is a cloud scheduled task.